A protocol produced by the clinical-trial-protocol skill, from the healthcare plugin in Anthropic's anthropics/healthcare repository, has 12 numbered sections. The first six carry these headers, which Step 5 of the skill checks for in the concatenated markdown file along with the remaining six:

```
# 1. STATEMENT OF COMPLIANCE
# 2. PROTOCOL SUMMARY
# 3. INTRODUCTION AND STUDY RATIONALE
# 4. STUDY OBJECTIVES AND ENDPOINTS
# 5. STUDY DESIGN
# 6. STUDY POPULATION
```